**`IssuerValidatorUsingConfiguration` in a C# MCP server**

`IssuerValidatorUsingConfiguration` is a `TokenValidationParameters` delegate that decides whether a token's issuer is acceptable. A Model Context Protocol (MCP) server using the C# SDK and ASP.NET Core's `AddJwtBearer` can use it to demand that both the token and the downloaded authorization server metadata name the expected issuer. It replaces `ValidIssuer`, which by itself would also accept whatever issuer the metadata names.

```csharp
var issuer = "https://auth.example.com";

options.TokenValidationParameters = new TokenValidationParameters
{
    IssuerValidatorUsingConfiguration = (tokenIssuer, _, _, configuration) =>
        tokenIssuer == issuer && configuration?.Issuer == issuer
            ? tokenIssuer
            : throw new SecurityTokenInvalidIssuerException("Unexpected issuer"),
};
```